`meetingsdk-auth-endpoint-sample` is Zoom's official auth endpoint sample for Meeting SDK signatures, hosted at `https://github.com/zoom/meetingsdk-auth-endpoint-sample`. Setting it up involves cloning it with `--depth 1`, copying `.env.example` to `.env`, editing `.env` to add the SDK Key and Secret, then installing dependencies and starting the server.

```bash
git clone https://github.com/zoom/meetingsdk-auth-endpoint-sample --depth 1
cd meetingsdk-auth-endpoint-sample
cp .env.example .env
# Edit .env with your SDK Key and Secret
npm install && npm run start
```